**I heard there's a push option for Zoom call-quality data so I don't have to keep hitting the Reports API. Is that true?**

It is. For Quality of Service data, the rate-limiting guide in the partner-built Zoom plugin, part of Anthropic's knowledge-work-plugins repository, recommends QSS in place of polling the Reports API. QSS is push-based, meaning the data is delivered to you instead of being fetched on a timer. The guide says QSS streams telemetry via webhooks/WebSocket and pushes data 4-6 times per minute. It also says the switch "drastically reduces API call volume", which is why QSS appears among the guide's practices for staying inside Zoom's rate limits.